After a wedding venue walkthrough, an event planner has her checklist written in Markdown and wants it saved as a shareable Zoom document with a link she can send to the caterer.

The tool for this is `create_file_with_content`, on the Zoom Docs MCP server bundled with the Zoom plugin in anthropics/knowledge-work-plugins. It creates a Zoom Docs document from Markdown, and its verified scope is `docs:write:import`. Only `content`, a Markdown string, is required. The optional `file_name` names the document, and the optional `parent_id` picks a parent file or folder; when `parent_id` is left out, the document goes under My Docs.

```json
{
  "content": "# Venue checklist\n- Confirm table count",
  "file_name": "Venue checklist"
}
```

A successful call returns `file_id` and `file_link`, so she has both an identifier and the link.